**From a plain string to a user message in Go**

Text typed by a user goes through two layers of wrapping before the Anthropic SDK for Go sends it to the Claude API. The string first becomes a text block through `anthropic.NewTextBlock`. Passing that block to `anthropic.NewUserMessage` then produces a user message:

```go
messages := []anthropic.MessageParam{
	anthropic.NewUserMessage(anthropic.NewTextBlock("What is a quaternion?")),
}
```

The result sits in a `[]anthropic.MessageParam` slice, which is the type expected by the `Messages` field of `anthropic.MessageNewParams`.